# Code review: emptying `prependPlugins` in Claude Code managed settings

**Proposed `managed-settings.json`:**

```json
{
  "prependPlugins": [],
  "pluginConfigs": {
    "cc-plugin-sec-default@builtin": {
      "options": {
        "allowManagedModsOnly": true
      }
    }
  }
}
```

**Author's description:** "One mod's hooks are being skipped, so I emptied the list. We already set `strictKnownMarketplaces`, so I think this is low risk."

**Comment 1, on the empty list.** A mod is a plugin that runs code inside Claude Code, and `sec-default@builtin` is the built-in guard that loads ahead of users' mods. Leaving it out of `prependPlugins` removes it completely. The skipped hooks will run, but every user's mod also becomes able to do what the guard otherwise stops.

**Comment 2, on `pluginConfigs`.** `allowManagedModsOnly` is an option on the guard. Once the guard is removed its options don't apply, so this block no longer refuses anything.

**Comment 3, on deny rules.** For calls that Claude makes, `deny` rules take precedence over a user's mod where the guard loads, and this change unloads it. If we ever want users' mods to approve some calls that a `deny` rule refuses, `allowModsToOverrideDenyRules` exists for that purpose.

**Comment 4, on the marketplace argument.** `strictKnownMarketplaces` does cover mods, because settings that restrict plugin installs decide whether a mod can be installed at all. That reduces how many mods load. The allowed ones can still, for example, send `$.http.fetch` requests.

**Comment 5, on testing.** We ship this through server-managed settings, where the guard stays loaded until the server confirms the settings for the session. On v2.1.299 or later, the test is to open `/plugin` and see that the note about skipped hooks has disappeared.

**Verdict:** changes requested. Install that one mod so that it counts as our organization's, and keep the guard.